A logistics startup runs one dispatcher agent that delegates to routing, invoicing and customs agents. The developer needs the dispatcher to pick up the newest invoicing agent while the other two stay exactly as tested. Her draft request lists only the invoicing agent.

In Claude Managed Agents on Amazon Bedrock (beta), the dispatcher is a coordinator, an agent that lists other agents, and an update replaces that list. The draft would leave the routing and customs agents off it. She has to send the whole list of agents.

A second detail concerns versions. An entry with no version moves to that agent's latest version, which could shift routing or customs away from the tested ones. The correct update names the invoicing agent's new version and keeps the existing `version` value on each of the other two entries.